Claire, a support lead at a cooking-school app, deleted several class recordings in Zoom's web portal and is surprised that the video files still sit in the company's S3 bucket.

The app uses Bring Your Own Storage (BYOS), where Zoom Video SDK writes cloud recordings directly to Amazon S3. As the Zoom plugin for Claude explains, the Zoom web portal manages only metadata, not S3 files. Deleting in the portal removes only the metadata.

If Claire wants a recording back, she can restore its metadata from trash within 30 days, which re-enables playback. After 30 days the metadata is permanently deleted and portal playback is gone, although the files remain in S3. For full control over BYOS recordings, the plugin's guide recommends using APIs.